`files.list` does not show a Claude Managed Agents (beta) session's output files the instant a turn ends. Indexing lags by about 1-3 seconds after the `session.status_idle` event, so files the agent wrote to `/mnt/session/outputs/` may be missing from a list requested right away. Code that lists outputs in response to that event should retry once or twice when the result is empty.